**Can my competitor rescore run every Monday, even with my laptop shut?**

*I have a custom `/heuristic-audit` skill in Claude Cowork, and the screenshots live in a local folder.*

It can run weekly, but not with the laptop off. For a scheduled task to use a folder on your computer, the computer must stay on and awake with the Claude desktop app open.

To create the task, open Scheduled in the sidebar or ask Claude:

```
Set up a scheduled task for Mondays at 10am: check Competitive/Teardown-Q2 for new screenshots and re-run /heuristic-audit, updating the scorecard and flagging any heuristic where a competitor overtook us.
```

Each Monday run picks up new screenshots dropped in the folder.